Lena maintains a library that takes outside contributions. She has just merged a repair to the policy file that Claude Approvals was refusing, but a dozen open pull requests still show the old failing result. She is considering asking each author to push an empty commit.

Claude Approvals, the GitHub check that reports who still has to approve, has a comment command for this. After the fix merges, Lena allows five minutes, then posts this on each open pull request whose check hasn't updated:

```
@claude approvals rerun
```

Pull requests from forks need more care. On one of those, Lena reads the change first and adds the latest commit's full SHA to the comment. Pull requests whose **Claude Approvals** check has already updated need no comment.